QuickBooks in Claude customers had completed more than 120,000 reconciliations, Anthropic reported on December 8, 2026. A reconciliation is the monthly task of matching a business's books to its bank activity, work that depends on accuracy. Anthropic cited the count while noting that many businesses were using the product to manage their finances.